**`claude://cowork/new`**

`claude://cowork/new` is the deep link that opens a new Claude Cowork session in Claude Desktop on macOS, Windows, and Linux. Its optional `q` parameter prefills the composer with text. The link is intended for "Open in Claude Cowork" buttons in your own tools.

```
claude://cowork/new
claude://cowork/new?q=Draft%20the%20Q2%20update&folder=%2FUsers%2Fme%2Fdocs&file=%2FUsers%2Fme%2Fdocs%2Fnotes.md
```

The longer example prefills "Draft the Q2 update", attaches the folder `/Users/me/docs` once the user confirms it, and attaches the file `/Users/me/docs/notes.md`. All values must be URL-encoded.